The `evals` directory of the GitHub repository anthropics/k12-teacher-skills holds evaluation rubrics. They are used to benchmark the quality of K-12 classroom materials, both those generated by the agent skills published in the same repository and similar artifacts. Learning Commons and Anthropic developed the rubrics jointly, and they describe the work as part of a shared commitment to transparent, field-grounded quality standards for AI in K-12 education.